Projects that use the tool runner in the `anthropic` Python SDK may have set up compaction on the client side. That setup is one of the things to review when upgrading from version 0.x to 1.x, so it needs to be located along with the other affected call sites. The string that reveals client-side tool-runner compaction in the code is `compaction_control`.